An instructional coach reviewing a set of generated ratio worksheets notices that the advanced group's sheet has a glossary and sentence starters. He wonders whether that is a mistake, since he expected such help only for struggling students.

It is intended. The math reference of Anthropic's `k12-lesson-differentiation` skill, in anthropics/k12-teacher-skills, lists three defaults that Claude applies silently, without announcing them. The tiers are below / at / above grade level. The UDL features, meaning sentence stems and a vocabulary glossary, appear in all three student worksheets rather than only the Below one, a requirement tied to rubric item O5. The scope is the full lesson, including the exit ticket.

So unless a teacher specifies otherwise, the coach should expect three tiers, language supports on every worksheet, and a differentiated lesson that runs through its closing exit ticket.